Henrik repairs bicycles and is about to print business cards. He wants the web address on them to be his shop's name, and he first needs to learn whether that name is still free.

A domain is a site's own address, such as mybusiness.com. The WeInc plugin for Claude has a component called own-domain, intended for when the user wants their site on its own address. Its listed example requests include "get a domain", "is this name available", "use my own domain" and "I want a proper link". WeInc's listing says the plugin lets users check and connect their own domain.

Henrik could begin by asking "is this name available" along with his shop's name. Had he already owned an address, "use my own domain" would be the closer example.